A university lab technician is writing her first Claude Code plugin and wants colleagues to be able to type a slash followed by a word to start an analysis. Older plugins she has looked at keep such actions in one folder, and she is unsure whether to copy that layout.

According to the plugin-dev command `/plugin-dev:create-plugin`, the `commands/` directory is a legacy format. For new plugins, user-invoked slash commands should be created as skills, each in its own folder:

```
skills/<name>/SKILL.md
```

The command notes that the two formats are loaded identically and that file layout is the only difference between them. Skills are its preferred format for both specialized knowledge and user-initiated actions. The technician's older examples are not broken, since `commands/` remains an acceptable legacy alternative, but her new plugin should use `skills/`.